Hovering over a request property in his IDE, the author of a garden irrigation planner sees a type name that differs from the class he wants to assign, and he starts hunting for a constructor or factory to wrap it. None is needed. In the Anthropic C# SDK, `Thinking` on `MessageCreateParams` is typed `ThinkingConfigParam?`, and that type converts implicitly from the concrete variant classes, such as `ThinkingConfigAdaptive`. The variant is assigned directly:

```csharp
using Anthropic.Models.Messages;

var parameters = new MessageCreateParams
{
    Model = "claude-opus-5-6",
    MaxTokens = 16000,
    Thinking = new ThinkingConfigAdaptive { Display = Display.Summarized },
    Messages = [new UserMessageParam { Content = "Plan watering for three beds over a dry week." }],
};
```

This configures adaptive thinking on Claude Opus 5.6, where the model decides how much to think, and opts in to summarized thinking text. The object is then passed to `client.Messages.Create` on an `AnthropicClient`.